**Q: I need to update my professor on a case and also send the client an appointment confirmation. Which legal-clinic plugin commands cover those?**

Two different commands apply in the legal-clinic plugin from Anthropic's anthropics/claude-for-legal repository. For the update to your professor, use `/status [audience]`. It is meant for updating someone on a case and produces a summary tailored to the audience you name: the client, the professor or the court. For the appointment confirmation, use `/client-letter [type]`, which handles routine correspondence built from templates. Its letter types include appointment confirmations, document requests and status updates. Both commands are among the six that the plugin's ramp skill teaches new students during semester onboarding.